Inviting a user, changing an organization member's role or listing API keys cannot be done through the Admin API on one of Claude's cloud platforms, because its available endpoints omit members, invites and API keys. What remains callable is workspaces, compliance settings, external keys, telemetry destinations and the beta Usage and Cost Analytics endpoints. The platform with this five-group list is Claude Platform on AWS.